**When a Claude Code behavior must be guaranteed**

Suppose a command must be off limits to Claude, or a script must run at a certain point in a Claude Code session. A sentence in `CLAUDE.md` or in a `.claude/rules/` file can't guarantee that, because such instructions are unenforced guidance. Use a permission to control the commands and tools available to Claude, or a hook to run the script. Both are configured in `settings.json` and don't depend on Claude's cooperation.